Proof is what the manager of a fishing-forecast app wants. Her developer says their own Google Cloud KMS key now covers the app's Claude Platform workspace, and she asks where she can see that for herself.

Customer-managed encryption keys (CMEK) give two signals. The first is in the Claude Console: after the key is attached to the workspace, the message **Workspace settings updated.** appears. The second is outside Claude: once the key takes effect, the cloud provider's audit log shows Anthropic's calls to the key.

On Google Cloud, that record depends on Cloud KMS Data Access audit logs (Data Read and Data Write), which are off by default. With them turned on, Cloud Logging records Anthropic's use of the key. The attachment itself is permanent, so the key can't be removed or replaced, and deleting it makes the protected data unrecoverable.